The job-post-builder skill in Anthropic's Small Business plugin calls the interview process a critical field of its role intake, because the interview guide is organized by stage and every stage gets its own question set. Claude asks how many rounds or stages there are and who conducts each one: recruiter, hiring manager, peer, skip-level or panel. It also asks what each stage is meant to assess, such as culture fit, technical depth or cross-functional collaboration, and whether any stage has a take-home exercise or work sample.